A consultant who builds quiz tools for several tutoring companies nearly ran a cleanup script against the wrong client. She now wants each admin script to begin by printing which Anthropic organization the loaded credential reaches, and she has been hunting for an `info` accessor to call.

The Claude Platform Admin API exposes organization info without any sub-resource. In the Python SDK, `retrieve()` is called directly on `client.beta.organization`:

```python
print(client.beta.organization.retrieve())
```

The call maps to `GET /v1/organizations/me`. The `ant` CLI follows the same shape, with no colon-joined suffix after the base command:

```bash
ant beta:organization retrieve
```

In the Go SDK the method has a different name, `Organization.Get(ctx)`. The Admin API accessors are in SDK releases from August 26, 2026 on.